`How Claude participates`, the per-channel choice for quieting Claude Tag (Claude working in a team's Slack), is guidance that Claude Tag follows. So are the muting commands such as `!mute`. Neither is an enforced boundary, and no organization-wide mention-only setting exists. The enforced controls are the spend limit, the `Who can tag Claude` setting, a connector blocked under Organization settings › Connectors, the `Enable Claude Tag` switch, and the enable switch of a workspace or channel, which is an Enterprise-plan capability.